**Email addresses without conversation text: what the server remembers about a reply**

With single sign-on in use, a self-hosted Claude Managed Agents server holds people's identifiers, possibly email addresses, alongside IDs for every reply that the model returns. The words of the conversation aren't included. The purpose is lookup: given a reply, an administrator can find which session it belongs to and who was behind it. The default lifetime is 45 days. This data is the server's model reply record.